**I asked Claude to "finish the sentence you were writing" after a tokenless stop, and it seems unaware of that sentence. Bug?**

That's expected with Resumable Messages (beta, Claude API). When you continue an unfinished turn by sending a new `user` message, the incomplete block isn't visible to Claude. To expose it, copy the incomplete text into a `text` block and place that block at the end of the `assistant` message.

While you're editing the turn, check its `connector_text` blocks. Delete any that isn't followed by a tool call or a `fallback` block. The tool blocks need preparing as well: `tool_result` blocks for `tool_use` calls that aren't skipped, and removal of unskipped `server_tool_use` or `mcp_tool_use` blocks without a result.